Certain routes in Claude Models on Google Cloud (Anthropic managed) affect the entire Anthropic organization instead of a single workspace. These are organization-level routes, and their permissions are checked on the organization. Among the predefined IAM roles, the one that carries those permissions is Claude Admin, `roles/claude.admin`. Its holder also gets all that `roles/claude.user` (Claude User) provides.